**`data/tunnel-domain` on a Docker Compose MCP tunnel**

`data/tunnel-domain` holds the stored domain on the first host of a Claude Enterprise MCP tunnel that runs on Docker Compose. To deploy a corrected domain or ID with a setup-issued server certificate, delete it from the deployment directory and run setup immediately. Without a setup token for the correct tunnel, the commands are:

```bash
sudo rm data/tunnel-domain
docker compose run --rm -T setup
```

Skip both if only an added host is wrong. Research preview tunnels need release 3.0.0 or later.